CreateAgent is the first call to make in Claude Managed Agents, a beta that requires the header `anthropic-beta: managed-agents-2026-04-01`. It creates the agent object, and the agent's configuration sits directly on that object: `model`, `system`, `tools`, `mcp_servers` and `skills` are all top-level fields of the request body. The Python and TypeScript SDKs expose the operation as `client.beta.agents.create`, and the Go SDK as `client.Beta.Agents.New`.

```json
{
  "name": "Code reviewer",
  "model": "claude-opus-5-6",
  "system": "You review code changes.",
  "tools": [{ "type": "agent_toolset_20260401" }],
  "skills": [{ "type": "anthropic", "skill_id": "xlsx" }]
}
```